**Q: Is there a way to let Claude query SNOMED CT directly rather than relying on what it remembers about clinical codes?**

Yes. The Claude marketplace lists a connector called SNOMED CT Terminology. SNOMED CT is a clinical terminology used in electronic health records, and the connector gives Claude direct access to it through SNOMED International's terminology server. With the connector added, Claude can search for SNOMED CT concepts, validate them and expand them. The listing sums this up as "Search, validate, and expand SNOMED CT concepts, directly from SNOMED International".